**Swapping between Claude Fable 5.2, Opus 5.6, Sonnet 5.6, and Haiku 5.5 without setting effort**

*My wrapper never passes an effort value. I figured they all fall back to the same setting. Do they? And is thinking optional on each?*

One of them differs. The effort parameter steers adaptive thinking, the mode in which the model decides how much to think. Its default on the Claude API is `high` for Claude Fable 5.2 and `medium` for Claude Opus 5.6, Claude Sonnet 5.6, and Claude Haiku 5.5. Switching your wrapper to Claude Fable 5.2 therefore changes the effort level you get.

As for thinking, adaptive thinking is always on for Claude Fable 5.2, Claude Opus 5.6, and Claude Sonnet 5.6. On Claude Haiku 5.5 it is on by default.